**Exercise: Recomputing a Score When the Measurement Was at Fault**

An eval score for a Claude-powered app can shift without any change to the app. This exercise, with invented numbers, follows the rules that the `/claude-api hillclimb` workflow applies when its improvement loop stalls.

*Setup.* A variant passes 30 of 50 cases, reported as 60%. The 20 non-passing transcripts include four cases that errored on a rate limit or timeout, three zero-scored cases with empty outputs after retries ran out, and two correct-looking answers that the grader rejected.

*The four errors.* Auth failures, timeouts, rate limits and environment setup errors that occur before the model produces scorable output are harness failures. Drop them from the denominator until the harness is fixed. The score becomes 30 of 46, about 65%.

*The three zeros.* This harness scored an infrastructure failure where it could have raised an error. Exhausted retries, stall ceilings and empty outputs are the markers, and such cases belong with the harness failures. A handling rule must be chosen before any comparison between variants. Counting them gives 30 of 46, while excluding them gives 30 of 43, about 70%.

*The two rejected answers.* These need a grader fix. Correcting the grades of this variant alone is not enough: every variant is re-graded in place from its stored outputs. Keep the old grades until they have been set against the new ones, and note the number of cases that moved and whether the ranking of variants changed. Overwrite only after that comparison.